**Okay, so I went through the browser approval for Sentry and Claude Code says it's connected, which is nice, but how do I know Claude is actually pulling anything from my Sentry account?**

Give it a question that depends on the service and watch the tool calls. In a Claude Code session, ask something like:

```text
What Sentry projects do I have access to?
```

Then check the output for tool calls labeled with the server's name, `sentry`. Claude Code labels each tool from an MCP (Model Context Protocol) server with the name you chose when you ran `claude mcp add`, so those labels show that the Sentry server is being used. If you registered it under a different name, look for that name instead.